# Questions about STEP files in the geometry estimate contract

*What is path C1?*
In Anthropic's claude-for-manufacturing plugin, the geometry estimate contract defines the part description that `rfq-to-quote` or an estimator hands to `quote-build`. Path C1 covers a STEP or other 3D file that arrives with no drawing.

*How is a STEP file read without CAD recorded?*
The contract's sample sets these fields:

```yaml
geometry_path: C1
drawing_revision_priced_to: null
model: { origin: customer_step, cad_backend: none, document_integrity: { result: not_applicable, detail: "STEP read as text without CAD (unverified)" } }
```

The drawing revision is null, no CAD backend is named, and the integrity result is `not_applicable`, with a detail explaining that the file was read as text and is unverified.

*Does `quote-build` accept such an estimate?*
Yes, after Gate 3, where the estimator rules on it. An `origin` of `customer_step` proceeds, and the plant's internal sheet states that the STEP import, or the text read of it, is unverified.

*Can it go ahead while still in draft?*
An `approval.status` of `draft` blocks rung 3 of the hours ladder, the rung that takes hours from the model, for that line. The estimator can allow those hours by saying so in the run, in which case the internal sheet records who did so and that the model was unconfirmed.

*Do features still need sources?*
They do. On path C1 each feature's `source_ref` names the STEP file. `quote-build` blocks any feature without a `source_ref`, treating it as an inference. If `model_checks` is null, the run only degrades and reports that no hand calculation was compared with the model.